**Claude for Desktop as a test host for MCP servers**

Claude for Desktop is an existing Model Context Protocol (MCP) host, an application that connects to MCP servers, and it can be used to test a server you have built, such as the Python weather server with its `get_alerts` and `get_forecast` tools. The latest version is available at https://claude.ai/download. Anyone who already has the app installed should update it to the latest version before testing.